`path` and `auth` are the two kinds of line to read in `doctor` output when you check that a Claude Enterprise MCP tunnel client uses an HTTP forward proxy. The `doctor` command shows how the client connects to Anthropic. For a pass, both `relay.anthropic.com` hostnames need a `path` line naming the forward proxy and an `auth` line beginning with `OK`. Each `path` line begins with `SKIP`, which isn't a fault: testing the connection is the job of the `auth` check. If the output falls short, stop, fix the cause, and rerun the command.